# Worked example: setting up a team with the Anthropic TypeScript SDK

An administrator wants an RBAC (role-based access control) group for a new team, plus a service account added to the team's workspace. The script uses the Anthropic TypeScript SDK. `client` is an SDK client, `rbacGroupID` and `workspaceID` hold IDs, and each `...Params` variable carries one call's parameters.

First the script looks at the existing groups and creates a new one. Both calls use /v1/organizations/rbac_groups.

```ts
await client.organization.rbacGroups.list({ ...listParams });     // GET, RBACGroupsPageCursor
await client.organization.rbacGroups.create({ ...createParams }); // POST, RBACGroup
```

A member is added next through /v1/organizations/rbac_groups/{rbac_group_id}/members, with the group ID as the first argument.

```ts
await client.organization.rbacGroups.members.add(rbacGroupID, { ...memberParams }); // POST, RBACGroupMember
```

For the service account, the workspace ID leads in both calls, and the path is /v1/organizations/workspaces/{workspace_id}/service_accounts. Adding is a POST that returns `ServiceAccountWorkspaceMember`, and listing is a GET that returns `ServiceAccountWorkspaceMembersPageCursor`.

```ts
await client.organization.workspaces.serviceAccounts.add(workspaceID, { ...addParams });
await client.organization.workspaces.serviceAccounts.list(workspaceID, { ...accountListParams });
```

Later the group needs an edit. Reading and changing it both go to /v1/organizations/rbac_groups/{rbac_group_id} and both return `RBACGroup`. The update is sent as a POST.

```ts
await client.organization.rbacGroups.retrieve(rbacGroupID);                    // GET
await client.organization.rbacGroups.update(rbacGroupID, { ...updateParams }); // POST
```

When the team disbands, a DELETE on that same path removes the group. The method takes only the group ID and returns `DeletedRBACGroup`.

```ts
await client.organization.rbacGroups.delete(rbacGroupID);
```